A design agency has twelve people with Claude accounts and forty in Slack. The studio manager has been collecting questions from the other twenty-eight and relaying them to Claude himself.

He can stop relaying. Claude Tag, the Claude that works in Slack channels on Team and Enterprise plans, has a `Who can tag Claude` setting whose default is `Anyone in your connected Slack workspaces`. Under it, anyone in the workspace can use Claude Tag in channels, whether or not they have a Claude account.

The same option reaches beyond the agency. In a Slack Connect channel shared with a client where Claude Tag answers, the other company's people can use it too. To review the choice, click `Edit` on the `Who can tag Claude` row at claude.ai's Organization settings › Products › Claude Tag.